**I sent one Messages API request, but my trace shows two `anthropic.model_request` spans. Shouldn't it be one per request?**

No, the mapping isn't one to one. An `anthropic.model_request` span stands for one run of a model, and a single Claude API request can involve several runs. A typical case is a server tool: the model runs once before the API executes the tool and again afterward, giving two spans. The Claude API emits this OpenTelemetry span for Messages API requests and for Managed Agents sessions. Its kind is `INTERNAL`, and it never has children, so it is always a leaf in the trace.